`X-Api-Key` is no longer the only header that a proxy or gateway in front of the Claude API can rely on. SDK releases and `ant` CLI releases that send API version `2026-10-21` by default transmit the API key as `Authorization: Bearer`. A gateway that reads nothing but `X-Api-Key` then causes 401 `authentication_error` responses. Microsoft Foundry clients are an exception, since they do not send the key that way. Change the gateway so that it reads `Authorization`.